**Where's the setting for which browser Cowork uses?**

It's in the Claude Desktop app, and you can change it at any time:

1. Open Claude Desktop and go to **Settings > Cowork**.
2. Under **Preferred browser**, choose "Built-in browser" or "Chrome (Claude in Chrome)".

The first option is Claude's own browser in the desktop app's side panel, and the second is the extension that works in your own Chrome browser. Claude Cowork then uses your preferred browser for web tasks unless you ask it to use the other one, so a one-off switch needs only a request and no change to the setting.